**Admitting Anthropic from any source to a Google Cloud bucket**

"From any source" is the condition to remember when a security team reviews network and access controls for an Enterprise Frontier Safeguards (beta) customer-owned bucket on Google Cloud. Anthropic's accounts need a way in to `storage.googleapis.com` that isn't limited by source, and in a VPC Service Controls perimeter you provide it with an ingress rule for those accounts. If your organization also uses IP filtering, confirm that it leaves Anthropic's accounts out of its reach. An IAM deny policy has to meet the same requirement.